**Finding how much each connector was used in the Claude API**

For a breakdown of an organization's connector use, the Claude API's Analytics group reports usage connector by connector. Each request concerns a given day, and cursors are used to page through the results. The GET endpoint that provides this per-connector view is Get Connector Usage, found at this path:

```http
GET /v1/organizations/analytics/connectors
```